ngrok, which the Zoom plugin's zoom-apps-sdk skill uses for local development of Zoom Apps, has a catch on its free tier: free ngrok URLs change on restart. According to the skill, every change requires updating 4 places in the Zoom Marketplace, namely the Home URL, the Redirect URL, the OAuth Allow List and the Domain Allow List. As a way around the repeated edits, the skill suggests considering a paid ngrok plan, which gives a stable subdomain.